**Detecting that only the start of a file came back**

Jonas, a data engineer, noticed that his Python agent's report on a long SQL dump covered only the early tables. He wants a warning whenever a whole-file read comes back incomplete.

The `Read` tool in the Claude Agent SDK for Python signals this. An output whose `type` is `"text"` has a `file` object with `filePath`, the returned `content`, `numLines` (lines returned), `startLine` (where the content begins) and `totalLines` (the length of the entire file). When a whole-file read exceeds the token cap, `truncatedByTokenCap` is present and True, and `content` holds just the first page.

Because that key is not always there, `.get()` is the safe lookup:

```python
def warn_if_partial(output: dict) -> None:
    if output["type"] != "text":
        return
    f = output["file"]
    if f.get("truncatedByTokenCap"):
        print(f"{f['filePath']}: got {f['numLines']} of "
              f"{f['totalLines']} lines from line {f['startLine']}")
```